Developers leaving the deprecated Claude Opus 4.5 on the Claude API need a replacement value for the model in their requests. Platforms other than the Claude API have their own model IDs, so the value differs there. On the Claude API, requests that currently name the old ID, `claude-opus-4-5-20251101`, should instead name the one Anthropic's November 23, 2026 notice specified:

```
claude-opus-5-5
```